**Q: Which key for reading the Claude Code default managed settings?**

Use an organization-level Admin API key that carries the `read:claude_code_managed_settings` scope. That is the accepted credential for `GET /v1/organizations/claude_code/managed_settings/rbac_group_default`, the Claude API endpoint that returns the default Claude Code managed settings. Check both properties: the key is an Admin API key at the organization level, and it has that read scope.

The key goes in the request like this:

```bash
-H "Authorization: Bearer $ANTHROPIC_API_KEY"
```

A valid key isn't sufficient alone. The Claude Code Managed Settings API is in beta and limited to Claude Enterprise organizations, and each request must also send `anthropic-beta: ce-claude-code-managed-settings-2026-10-06`.